**How to find a Claude Tag workspace from its Slack identifier**

The beta List Slack Workspaces endpoint of the Claude API, `GET /v1/organizations/claude_tag/slack_workspaces`, normally returns the organization's own set-up Slack workspaces, most recently created first. One query parameter narrows the result to a single workspace.

1. Get Slack's identifier for the workspace. It starts with `T`, for example `T0123ABCD`, and it appears in a Claude Tag workspace object as `slack.workspace_id`.
2. Send it as `slack_workspace_id`. The object's `id`, which starts with `slws_`, is not the value this parameter takes.

```bash
curl "https://api.anthropic.com/v1/organizations/claude_tag/slack_workspaces?slack_workspace_id=T0123ABCD" \
    -H 'anthropic-version: 2026-10-21' \
    -H 'anthropic-beta: experimental-claude-tag-2026-10-21' \
    -H "Authorization: Bearer $ANTHROPIC_API_KEY"
```

3. Read `data`. It contains that workspace alone, or it is empty when the workspace is not set up. A workspace of a Slack Enterprise Grid that the organization has connected returns 404 until it is set up.
4. Take `id` from the returned object.

Both `anthropic-version` and `anthropic-beta` in the request are optional headers on this endpoint.

This lookup is the way to recover after a workspace has been removed and set up a second time. As long as a workspace stays set up, its `id` is fixed, and so is `created_at`, which records when the setup happened regardless of the route used. Removal followed by a fresh setup produces a different `id`, and the earlier one goes on returning 404. Repeating the steps above with the `T` identifier gives the current `slws_` value.